**Prompt review: a stock screen written for Claude**

*Submitted prompt*

```
Find me good value stocks
```

*Comment 1: the criteria are undefined.* "Good" has the same weakness as "good companies" or "strong performance": two analysts would read it in two ways, and Claude's picks may not fit what you meant. State the criteria as quantitative thresholds. The improved core of the prompt is:

```
Find companies with P/E below 15, positive free cash flow, and revenue growth above 5%
```

P/E is the price-to-earnings ratio. With three testable conditions, Claude identifies companies that match your investment philosophy and your screening parameters. Precision of this kind is particularly important when you build a screen or look for investment candidates, which is exactly the job here.

*Comment 2: no data source is named.* Say which financial integration Claude should draw on, such as Daloopa or Kensho/S&P Global.

*Comment 3: data freshness is unstated.* Specify whether the screen should run on the latest available figures or on specific historical data.

*Comment 4: nothing asks for sources.* If accuracy is critical for this screen, request source citations in the prompt.

*Revised prompt*

```
Using Kensho/S&P Global and the latest available data, find companies
with P/E below 15, positive free cash flow, and revenue growth above 5%.
Include source citations.
```

The revision keeps the three thresholds unchanged and adds the source, the freshness requirement and the request for citations around them.